**Authorization decision flowchart (Zoom plugin for Claude)**

The authorization decision flowchart in the Zoom plugin's authorization-patterns reference lays out how a developer's backend can evaluate an incoming request. It asks four questions in a fixed order: is a token present, is the token valid, does it have the required scopes, and does it have resource access. A "no" at any point ends the flow with an error response. The operation executes only after all four answers are "yes". The flowchart models logic for the developer's own application rather than Zoom's internal mechanisms.